Dotted names such as `upstream.tls.ca_file` describe nested keys in the configuration of `mcp-proxy`, the proxy in the Claude Enterprise MCP tunnel stack. The field list is `routes`, `upstream.allowed_ips`, `upstream.tls.ca_file`, `upstream.tls.include_system_cas` and `log_level`. That last field defaults to `info` and also accepts `debug`, `warn` or `error`. All five configure `mcp-proxy` and do not configure a forward proxy. With an unrecognized key in its configuration, `mcp-proxy` doesn't start.